**When your deployment is called something like `team-prod`**

Claude Code v2.1.312 or later handles an unrecognized, unmapped deployment name by choosing the fallback models it would use for a Fable model when a safety classifier flags a request. This concerns sessions on Microsoft Foundry, Amazon Bedrock, and Google Cloud's Agent Platform. A deployment that actually serves Sonnet 5.5 or later, or Opus 5 or later, should be identified so that its own version's fallback steps apply. Do that by linking the version's ID to the deployment name in `modelOverrides`, then completing the automatic fallback setup for that version.